The first test session in the NVIDIA OpenShell quickstart for Claude Managed Agents runs five commands to confirm that `policy.yaml`, the sandbox policy, holds. The expected results are:

| Command | Expected result |
|---|---|
| write to `/workspace` | succeeds |
| write to `/tmp` | succeeds |
| write to `/etc` | `Permission denied` |
| `curl https://example.com` | `curl: (7) Failed to connect` |
| `curl https://api.anthropic.com/v1/models` | 403 body with `"error":"policy_denied"` |

The last result differs from the `example.com` failure because the host `api.anthropic.com` is allowed while the `/v1/models` route is not.